**An empty array or a batch 200 settles nothing about enforcement**

Two results mislead when testing whether edited Claude history draws an error. An empty array is no proof of anything, and a 200 from the Message Batches API arrives in both cases. The informative results are `thinking_mismatch_allowed` entries (no error) or a 400 absent from the same request with unedited history (error). To obtain them, edit one of the target model's own conversations ahead of a `thinking` block, omit `prefix_mismatch_behavior`, and include the beta header `thinking-binding-controls-2026-08-01`. That procedure probes enforcement of the preserved-thinking check.